**Q: Zoom Meeting SDK, Linux. Subscribing to one participant's raw video: which calls?**

Three, as shown in the Zoom plugin's Meeting SDK Linux guide. Create a renderer with your delegate, set its resolution, then subscribe it to the user's video:

```cpp
IZoomSDKRenderer* video_renderer;
createRenderer(&video_renderer, new VideoRecorderDelegate());
video_renderer->setRawDataResolution(ZoomSDKResolution_720P);
video_renderer->subscribe(user_id, RAW_DATA_TYPE_VIDEO);
```

`VideoRecorderDelegate` is your own class derived from `IZoomSDKRendererDelegate`, and it receives the frames. `user_id` identifies the participant, and `RAW_DATA_TYPE_VIDEO` selects video as the data type. The guide's recording bot uses 720P here and makes these calls once it has joined the meeting and started raw recording.